The troubleshooting table in the scvi-tools skill's sysVI reference (bio-research plugin, `anthropics/knowledge-work-plugins`) covers two opposite failures of cross-system integration, where a system is a technology or study. When systems don't mix, the table says the effects are too strong, and the fix is to use more genes and increase `n_latent`, the number of latent dimensions. Over-correction is attributed to a model that is too aggressive, and the fix is to reduce `n_layers` or use scANVI.